**Every guide on RAG with Claude mentions a "vector database." What makes it different, and what goes in it?**

A vector database is a specialized database optimized for storing, comparing and searching through long lists of numbers. Embeddings, the numerical representations that an embedding model produces from text, are exactly that kind of list.

In a retrieval-augmented generation (RAG) pipeline, the vector database holds the normalized embeddings of your document chunks, each scaled to a magnitude of 1.0. You load them in during preprocessing, before any user shows up. Later, when a question arrives, you give the database the embedding of that question, and it returns the closest stored one. The chunk behind that match is what you add to the prompt for Claude.